A test production setting is where a Claude ticket routing prompt shows how well it works. Without deploying the prompt there and running evaluations, its quality is hard to know. The evaluation compares performance with success criteria and thresholds that were established earlier, and the result determines whether the solution is ready. Prompts often need testing and optimization before they reach that point.